A test suite for a sports-league fixture generator checks that older models still reason after every venue lookup. The developer wrote a single list, Claude Opus 4.5 and Claude Haiku 4.5, and planned to loop it over three platforms.

What the tests exercise is interleaved thinking, Claude's reasoning between tool calls, and its beta tier on the Messages API is not the same everywhere:

* Claude Models on Google Cloud (Google managed): Claude Opus 4.5 and Claude Haiku 4.5
* Microsoft Foundry (hosted on Anthropic): Claude Opus 4.5 and Claude Haiku 4.5
* Microsoft Foundry (hosted on Azure): Claude Haiku 4.5 only

The suite should therefore drop the pairing of Claude Opus 4.5 with the Azure-hosted option. The five remaining cases each need the deprecated extended thinking plus the beta header `interleaved-thinking-2025-05-14`, because these two models interleave only with both.